**Q: I thought `disabledBuiltinTools` was all or nothing. Can I turn off web search just for Code in Claude Desktop and leave it on everywhere else?**

You can, since Claude Desktop v19.9903.0 (2026-12-10). That release changed the `disabledBuiltinTools` setting for third-party (3P) deployments so that an entry for `WebSearch` or `WebFetch` can cover only Code, or everything except Code. Your case is the first kind, applied to `WebSearch`. One warning matters if any computers still run an earlier release: keep at least one plain entry in the list. Without a plain entry, older versions turn off every built-in tool. The release named `WebSearch` and `WebFetch` as the two tools whose entries can be narrowed this way.